# Troubleshooting: Claude Code asks before an `rm` that an allow rule matches

**Symptom.** A permission rule allows the command, yet Claude Code still stops and asks for approval before running `rm` or `rmdir`.

**Background.** Claude Code's permissions system evaluates permission rules for tool calls. The rules determine one of three outcomes: the call runs, it is blocked, or it waits for approval. Administrators can add rules of their own through managed settings.

**Cause.** When the permission mode is `default`, an `rm` or `rmdir` command that Claude Code recognizes as removing the working directory or another critical path requires approval. An allow rule that matches the command does not bypass this prompt, so the behavior is expected.

**The opposite symptom.** A critical-path removal can also go through with no prompt. Check whether the sandbox's auto-allow mode is on, because under that mode some critical-path removals in inline scripts run without the approval. Also confirm that the permission mode is `default`, since that is the mode in which the requirement is defined.

**What the prompt does not guarantee.** The approval is a permission gate and not a sandbox. It covers commands that are recognized as critical-path removals. Bash rules have a limit of their own, because there are command forms that a Bash rule does not match.

**If the goal is to limit writes.** Use filesystem controls to decide what the agent can write. Claude Code also has a sandbox mode, in which Bash commands can run in a sandboxed environment with restricted filesystem and network access.